A team maintains a coding agent on the Claude API whose instructions have piled up over a year. They want it cheaper, but nobody knows which rules the model follows, so they have been deleting paragraphs on instinct.

An engagement census replaces the guessing. Before editing the scaffold (the standing instructions around the agent), the team goes through transcripts it already has and counts the artifact each instruction demands. Typical artifacts are plan-file writes, forced reasoning blocks, capped or repeated reads, test suite runs after every edit, and narration phrases. The prompt's own occurrences of each marker are subtracted from the totals.

The counts separate instructions the model acts on from text it passes over. That split matters because prompt cost follows the extra actions triggered, and ignored text is nearly free while cached.